When the owner of a member-owned Plugin gives a share, the Claude API describes that single grant with one object. The grant carries no identifier of its own, and the API treats it as read-only: it can be read there but not modified. This object type is named `PluginShare`, and it belongs to the shares part of the organization Plugins endpoints, under `/v1/organizations/plugins/{plugin_id}/shares`.